Two accounts with no link between them can't share earlier reasoning from certain Claude models. When Claude Haiku 5.5, Claude Sonnet 5.5, Claude Sonnet 5.6, Claude Opus 5.6, Claude Mythos 5.2 or Claude Fable 5.2 generates a thinking block, only the generating account or a linked account gets to use it on later turns. The meaning of "your account" varies by platform, so check it for the platform you call. This limit belongs to preserved thinking, which decides which resent thinking blocks a Claude model can use.